# Worked example: a pulse for a shop with QuickBooks and three payment connectors

Suppose a shop has connected QuickBooks, PayPal, Square and Stripe, and runs the business-pulse skill from Anthropic's Small Business plugin. The amounts below are invented for illustration and are in the shop's own currency.

**Cash and revenue.** The skill maps the bank balance to `cash_flow_quickbooks_account`, adding a change from the prior week if available. Month-to-date revenue against the prior month comes from `profit_loss_quickbooks_account`. If the top level of that response shows `totalExpenses` of 0 and `grossProfitMargin` of 100% while the rows hold real expenses, that is the defect the skill documents. It says never to read `totalExpenses`, `grossProfit` or `grossProfitMargin` there, and to use the report rows or `monthlyBreakdown`.

**Receivables.** Three unpaid invoices in the QuickBooks invoice list are 12, 45 and 70 days past due. They fall into the 0–30, 31–60 and 61+ buckets. Only the last two are more than 30 days overdue, so those are listed with customer, amount and days overdue.

**Settlements.** PayPal completed 3,000 in the last 7 days and Square 2,000. With both connected, the pulse reports 5,000 combined plus each per-source figure, and compares this 7 days with the prior 7. A pending PayPal transaction of 250 is flagged because it exceeds 200, whereas one of 150 is not.

**Stripe.** Revenue is the paid invoices in the window, read with `list_invoices`. A failed charge of 320, found by an API read of charges or payment intents, passes the 200 threshold and is flagged. A dispute opened in the window goes on the watch list by name.